# Design note: where Claude Code's native messaging host file lives

Claude Code's Chrome integration relies on a native messaging host configuration file named `com.anthropic.claude_code_browser_extension.json`. Claude Code installs it the first time you enable the integration with the Claude in Chrome extension. Two properties of this file matter when a connection fails.

**It is read at startup.** Chrome loads the file when it launches. If the extension goes undetected on your first try, restart Chrome so that it picks up the new configuration.

**Its location depends on the browser and operating system.** On macOS and Linux the file sits in a directory; on Windows you check a key in the Windows Registry.

| Browser | Platform | Location |
|---|---|---|
| Google Chrome | macOS | `~/Library/Application Support/Google/Chrome/NativeMessagingHosts/` |
| Google Chrome | Linux | `~/.config/google-chrome/NativeMessagingHosts/` |
| Google Chrome | Windows | `HKCU\Software\Google\Chrome\NativeMessagingHosts\` |
| Microsoft Edge | macOS | `~/Library/Application Support/Microsoft Edge/NativeMessagingHosts/` |
| Microsoft Edge | Linux | `~/.config/microsoft-edge/NativeMessagingHosts/` |
| Microsoft Edge | Windows | `HKCU\Software\Microsoft\Edge\NativeMessagingHosts\` |
| Brave | macOS | `~/Library/Application Support/BraveSoftware/Brave-Browser/NativeMessagingHosts/` |
| Brave | Windows | `HKCU\Software\BraveSoftware\Brave-Browser\NativeMessagingHosts\` |

The Brave rows illustrate a general rule. Chromium-based browsers other than Chrome and Edge read the same file, each from a configuration directory named after the browser, and on Windows each one has a registry key of its own.

Checking these locations is a late step. Do it when the connection still fails after you have selected "Reconnect extension" in the `/chrome` menu and restarted Claude Code and the browser. Windows Subsystem for Linux isn't a supported setup for Chrome integration, so the Linux rows don't apply to WSL.